**Returning to an earlier session from Python**

Going back to a previous exchange with the Python Agent SDK depends on which one is wanted. If a particular session is the target and its ID is known, that ID is passed as `resume` in `ClaudeAgentOptions`. If the latest conversation is the target, the option is `continue_conversation=True`. The defaults, `None` for the first and `False` for the second, leave both behaviors off.

```python
from claude_agent_sdk import query, ClaudeAgentOptions


async def follow_up(previous_session_id: str):
    options = ClaudeAgentOptions(resume=previous_session_id)
    async for message in query(prompt="Add tests for that server", options=options):
        print(message)
```